Admin API write methods in Anthropic's Python SDK gained a new error on 2026-11-09 with release 2.7.0. Ten days later, on 2026-11-19, release 2.11.0 extended that same error to the Admin API's plugin methods. For both groups of methods the error carries the name `sandbox_egress_restricted`.